`line` tells a Claude Models API caller which model line a given model belongs to. Claude Opus 4.5 and Claude Opus 4.6, for example, both return `opus`, and a model outside every line returns `null`. The field suits grouping, such as arranging entries in a model picker. Two cautions apply. Read `line` directly and don't derive it from the model's `id`. Also expect unfamiliar values, since Anthropic might add more lines.